# Worked example: logging what a research thread used

A developer archives a Managed Agents (beta) session thread, one execution thread within a session, on the Claude API and wants a log entry about it. The curl request is:

```bash
curl https://api.anthropic.com/v1/sessions/$SESSION_ID/threads/$THREAD_ID/archive \
    -X POST \
    -H 'Content-Length: 0' \
    -H 'anthropic-version: 2026-10-21' \
    -H 'anthropic-beta: managed-agents-2026-04-01' \
    -H "Authorization: Bearer $ANTHROPIC_API_KEY"
```

An excerpt of the example response:

```json
{
  "id": "sthr_011CZkZVWa6oJjw1rgXZpnBt",
  "session_id": "sesn_011CZkZAtmR3yMPDzynEDxu7",
  "agent": {
    "id": "agent_011CZkYqphY8vELVzwCUpqiQ",
    "model": {
      "id": "claude-opus-5-5",
      "effort": {"type": "low"},
      "inference_geo": "inference_geo",
      "speed": "standard"
    },
    "tools": [
      {
        "configs": [],
        "default_config": {
          "enabled": true,
          "permission_policy": {"type": "always_ask"}
        },
        "type": "agent_toolset_20260401"
      }
    ]
  },
  "usage": {
    "cache_creation": {
      "ephemeral_1h_input_tokens": 0,
      "ephemeral_5m_input_tokens": 0
    },
    "list_cost": {"amount": "2500", "currency": "USD"},
    "server_tool_use": {"web_fetch_requests": 0, "web_search_requests": 3}
  }
}
```

**Identity.** Three IDs appear, each with a type prefix: `sthr_` marks the thread, `sesn_` the session and `agent_` the agent.

**Configuration.** The model name is read from `agent.model.id`, because `model` is an object that also reports `effort`, `speed` and `inference_geo`. The `agent_toolset_20260401` entry has an empty `configs` list, and its `default_config` is enabled with the `always_ask` permission policy.

**Activity.** Under `server_tool_use`, this thread made three web searches and no web fetches. Under `cache_creation`, the `ephemeral_5m_input_tokens` and `ephemeral_1h_input_tokens` counters are both zero.

**Cost.** The `list_cost.amount` value is the string `"2500"`, paired with the currency `"USD"`, so logging code should expect a string. It should also allow for gaps: `list_cost` and `server_tool_use` are absent until their tracking is available for the thread. A budget is enforced against the session's aggregate cost, not this per-thread figure.